The task budgets beta header, `task-budgets-2026-03-13`, doesn't belong on a Claude API message thread that uses the `compact_20260112` edit for threshold compaction (beta). With that header, the `compaction` summary block might contain a value in `encrypted_content`. The API serves a create request built on such a block but doesn't store it. If the conversation needs task budgets, send it without `thread`.